**Where in the workspace rate limits response do I find the actual numbers, like requests per minute?**

Look in the `limits` array of each entry returned by the Claude API's beta List Workspace Rate Limits endpoint (`GET /v1/organizations/workspaces/{workspace_id}/rate_limits`). Every item in that array has four fields:

- `type` names the limiter type, for example `requests_per_minute` or `input_tokens_per_minute_cache_aware`.
- `value` is the workspace's number for that limiter type.
- `org_limit` is the organization-level number for the same limiter type, or `null` if the organization has none configured.
- `source` says whether `value` is a workspace override or comes from the organization.

Find the item whose `type` is `requests_per_minute` and read its `value`. If the workspace has no override for it, the item is listed only with `include_inherited=true`.